**We're about to evaluate coding agents at my company. How did Deepgram choose, and what did it look at?**

Deepgram ran a real-world bake-off of Claude Code against other coding agents. That was the first step of DG2, the company's name for rebuilding itself as an agentic company. Anthropic's case study lists four things that mattered most:

- raw model quality on Deepgram's Rust, Python and infrastructure-as-code codebases
- fit with existing internal tools
- the agent's ability to verify its own work
- zero-friction access for every engineer

One of Deepgram's power users weighed in on model quality after Claude Opus 4.6 arrived: "The model is just better, full stop." The same user added, "Everything else is moot."